`Unable to Move Resource State` is the message that stops a plan when a Terraform `moved` block tries to change the type of an Anthropic Terraform provider resource. A `moved` block can change a resource's address, but it can't change its type. For a workspace going from `anthropic_workspace` to `anthropic_beta_workspace`, the steps to follow are on the `anthropic_beta_workspace` reference page in the Terraform Registry: https://registry.terraform.io/providers/anthropics/anthropic/latest/docs/resources/beta_workspace